**"Company context" in Common Room's account-research skill**

Company context, as the Common Room plugin's `account-research` skill defines it, is what the user's own company sells and who it sells to (its ICP). The skill tells Claude to load it only for steps that use it, namely fit, ICP or positioning, and to skip it for plain lookups. The first place to look is `Me.company`, which gives the company's name, domains and a summary. If that is empty, Claude looks the company up as an Organization, then searches the web. When neither helps, it asks the user, once per session.